Who gets to approve a freshly built eval harness for a Claude app? In the Claude API skill's `/claude-api build-eval` workflow, the human user does, and the AI agent that assembled the eval does not. Until that approval exists, a runner based on `runner-scaffold.mjs` stops with exit code 2, which is expected behavior on a first run. The user grants approval by running the runner one time with `--approve-harness`.